On Claude Haiku 4.5, thinking from previous assistant turns is not kept by default; only the thinking for the turn in progress is. Earlier Haiku models work the same way, and so do Claude Sonnet 4.5 and earlier and Claude Opus 4.1 and earlier. This is the behavior whenever a Claude API request lacks the thinking block clearing strategy, `clear_thinking_20251015`, which belongs to the context editing beta.